The confirmation screen in the Claude Team plan's monthly-to-annual switch displays the total cost of the upgrade. An Owner or Primary Owner reaches it after clicking "Switch to Annual" in the Billing settings or "Switch to Annual plan" on the /upgrade page. The screen appears before the change is confirmed, so the amount is visible ahead of the final click on "Confirm subscription."